**Q: In our monorepo, the code intelligence plugin in Claude Code keeps flagging imports of our own internal packages as unresolved, though they're valid. Which Claude Code setting fixes that? I assume Claude won't edit those files until the errors clear.**

No setting is needed, because there's nothing to fix on the Claude Code side. The reports come from the language server that the plugin connects to. When that server isn't configured for the workspace, it can report unresolved imports for internal packages, and those diagnostics are false positives.

The assumption about editing is also mistaken. These diagnostics don't stop Claude from editing code, so work on those files can continue while the false reports are showing.